**Q: In my React app I create the Zoom embedded client once, outside the render path, instead of on each render. Is that correct, and what comes next?**

That is correct. The Zoom plugin's zoom-meeting-sdk-web skill says the Component View client from `ZoomMtgEmbedded.createClient()` should be created once, not on every render. Its Zoom Meeting SDK for Web quick start then awaits `client.init()` with `zoomAppRoot` (the container element), `language`, `debug: true` for debug logging, `patchJsMedia: true` and `leaveOnPageUnload: true`. Next it awaits `client.join()`, with both calls inside a try/catch.

```javascript
const client = ZoomMtgEmbedded.createClient();

async function startMeeting() {
  try {
    await client.init({
      zoomAppRoot: document.getElementById('meetingSDKElement'),
      language: 'en-US',
      debug: true,
      patchJsMedia: true,
      leaveOnPageUnload: true,
    });
    await client.join({
      signature: signature,
      sdkKey: SDK_KEY,
      meetingNumber: '1234567890',
      userName: 'User Name',
      password: 'meeting-password',
    });
  } catch (error) {
    console.error('Failed to join:', error);
  }
}
```